An admin at a warehouse-robotics vendor has reloaded the Security posture page in claude.ai, yet it still says that an attestation may have a comment that couldn't be loaded. **Attest** remains unclickable, and he wants to know what to do next.

When this message stays after a reload, the step is to contact the Anthropic account team. The warning against clearing the attestation still holds: clearing might not end the message, and it deletes any comment on the attestation with no undo.

One check helps tell the causes apart. He asks another member who can attest whether that member gets the message too. If the page failed to load comments for him, the colleague might load the page without the message. If the page cannot load one stored comment, every member gets the message, because the organization's comments load together.